**Q: A colleague mentioned adding Pliant to Claude. I've never heard of it. What is Pliant, and what does connecting it to Claude do?**

Pliant is a corporate card and spend management platform. It has a listing in the Claude marketplace, and adding it lets you query and manage your Pliant data directly in Claude. The listing names four kinds of data: corporate spend, cards, team and accounting. You can both look things up and make changes, such as exploring transactions or requesting a card. All of this happens within your existing Pliant permissions, so the data Claude can reach through the connector is the data that your Pliant role already permits.